**Q: Which variables does tres-export-3rd-party-contacts send to `accountTxsSummary`, and how does it cope with more than one page of results?**

The first request from this TRES Finance plugin skill uses these variables:

```json
{
  "limit": 500,
  "offset": 0,
  "identificationState": "UNIDENTIFIED",
  "excludeInternalAccounts": true,
  "fiatCurrency": "usd"
}
```

Each call asks for up to 500 rows of unidentified addresses, excludes internal accounts and sets the fiat currency to `usd`. To cover everything, the skill tells Claude to paginate: raise `offset` by 500 on each call, so 0, then 500, then 1000, and keep going until all the entries reported in the response's `totalCount` have been collected.